A data scientist at a logistics firm hears that Anthropic's trip-planning example is worth studying, but she does her work in notebooks and would prefer not to set up a whole app to learn the ideas.

Two notebooks in the anthropics/claude-cookbooks repository suit her: `CMA_coordinate_specialist_team.ipynb` and `CMA_watch_subagents_live.ipynb`. They cover the same `multiagent` and `event_deltas` features of Claude Managed Agents as the road trip planner app, in notebook form. Claude Managed Agents, abbreviated CMA in the file names, is Anthropic's hosted runtime for stateful, tool-using agents.

The road trip planner itself moved to anthropics/claude-quickstarts because it is a runnable app, whereas claude-cookbooks keeps the notebook demos, these two among them. To study `multiagent` and `event_deltas`, she can stay in claude-cookbooks and open those two files.